**Q: What is the plugin named `third-party` in Get Plugin Usage? Nobody here installed it. And why is `attributed_list_price` suddenly `null` for our in-house skill?**

Both can come from the November 20, 2026, session counting change in the Claude Enterprise Analytics API. For Chat and Cowork unified chats that the change reached, the API did not get the names of some skills and plugins that Anthropic did not make, such as your organization's own.

Get Plugin Usage could show those plugins under the `plugin_name` value `third-party`. In Get Skill Usage, spend for those skills could leave out the affected chats, so `attributed_list_price` could be lower or `null`, and `estimated_overage_spend` could be lower. In List User Activity, `distinct_skills_used_count` could also leave those skills out.